# Field notes from a flaky-network deployment

Our inspection app runs on tablets with unreliable connections and reaches Claude through Amazon Bedrock. We tried Resumable Messages (beta), which resumes an unfinished turn with a resumption token, and recorded what we learned.

**The API surface mattered first.** On `bedrock-runtime`, the feature works through InvokeModel and not through Converse, so we moved our calls to InvokeModel. It is also missing from AWS GovCloud. Beyond Bedrock, the beta is on the Claude API, Claude Platform on AWS, Microsoft Foundry, and both the Anthropic managed and Google managed Claude Models on Google Cloud.

**It didn't help with our most common failure.** Most drops hit the first request of a turn. The token comes only at the end of a response, so a first request that loses its connection leaves nothing to resume with. Those cases go through the error recovery steps of streaming messages.

**Saving earlier resuming requests paid off.** When a later response left a turn unfinished with no usable token, we resent an earlier resuming request with its own token and blocks, and dropped the responses that had followed it. The approach has a time limit, since it stops working when that token expires. It can also run server tools again.

**What we store now.** For each open turn, the app keeps every resuming request together with its token and its blocks.